A Ruby app that drafts replies for a customer support inbox can reach Claude through either its Bedrock client or its Vertex client. Its diagnostics page prints a default version for each, read from a constant on the client class. The developer is preparing to adopt the Claude Ruby SDK release for API version `2026-10-21` and wants to know whether that page needs work.

It does, because both constants are removed in that release: `Anthropic::VertexClient::DEFAULT_VERSION` and `Anthropic::BedrockClient::DEFAULT_VERSION`. Lines like these refer to names the SDK no longer defines:

```ruby
puts Anthropic::VertexClient::DEFAULT_VERSION
puts Anthropic::BedrockClient::DEFAULT_VERSION
```

As part of the upgrade, the developer should search the app, its tests and its scripts for `DEFAULT_VERSION`, then take out each reference to these two constants.